"Start the new proxy" is step 2 of the no-gap Docker Compose change for a Claude Enterprise MCP tunnel, in which a second Compose project starts before the first stops. The step stores the current project's name in `OLD` and a new name in `NEW`, then starts only the `mcp-proxy` service of the new project and prints its log. Run it in the install's deployment directory:

```bash
OLD=$(docker compose config | sed -n 's/^name: //p'); NEW=mcp-tunnel-$(date +%s)
docker compose -p "$NEW" up -d mcp-proxy && sleep 5 && docker compose -p "$NEW" logs mcp-proxy
```

Go on only if the log shows `mcp-proxy listening`.